`cma-server-admin` provides three subcommands for repairing environment keys after a database restore of self-hosted Claude Managed Agents. Workers authenticate with these keys, and the restore resets them to the moment of the backup.

- `list-keys` shows the keys of an environment.
- `revoke-key` revokes a key, which you need because any key revoked after the backup is valid again.
- `mint-key` issues a new key, which you need because any key created after the backup no longer exists.

Run them once the old server, the server of the release that the backup came from, has started.